Nadia has six terminals open, each running Claude Code in a separate worktree of her project, plus three conversations in the desktop app and one cloud job. She asks Claude in the app what else is running, and it reports just two sessions.

That answer is expected. When working across sessions in the Code tab of Claude Desktop, Claude sees only sessions that the desktop app runs itself: local, SSH, and WSL sessions. It doesn't see cloud sessions or sessions started from the terminal CLI or the VS Code extension, even in worktrees of the same project. It also never lists the session she is asking from, which leaves two.

To reach her terminals, Nadia needs a separate feature, cross-session messaging, which lets Claude message her other Claude Code sessions, including terminal sessions.